A team that reaches Claude through a cloud provider can still show status notes between tool calls. Microsoft Foundry, Claude Models on Google Cloud in both its Google managed and Anthropic managed forms, Claude Platform on AWS, Amazon Bedrock and Amazon Bedrock (bedrock-runtime) all offer the capability in beta, as does the Claude API. For bedrock-runtime, the beta name travels inside the request body:

```json
"anthropic_beta": ["thinking-display-updates-2026-08-18"]
```

The feature that these platforms support is progress updates, displayed by setting `thinking.display` to `"updates"`.